**`X-Proxy-Error: blocked-by-allowlist`**

`X-Proxy-Error: blocked-by-allowlist` is the header on the `403 Forbidden` response that a web request receives when it targets a host that isn't allowed in the advanced file analysis sandbox, the isolated VM where Claude runs code during Chat in Claude Desktop on third-party (3P). Allowed hosts are those in `allowedEgressHosts` and, for a plugin's command-line tool, those its plugin declares. `pip install` surfaces the block as `Tunnel connection failed: 403 Forbidden`. Sandbox network access needs Claude Desktop 2.42304.0 or later.